Screens in shopping malls and corner cafés run on the same digital signage software, and the vendor's help desk sorts messages purely by topic. A mall operator whose displays have all gone dark waits in the same line as a café owner asking about a font glitch, because both messages count as technical.

A support ticket router built on the Claude API should not rely on user intent (what the customer wants) alone. Routing and prioritization might also be influenced by urgency, customer type, service level agreements (SLAs) or language. The developer should consider these other criteria while building the automated system. For this vendor, that means deciding how an outage, a large account with a response-time contract, or a message written in Portuguese changes the destination queue and the ticket's place in it, and then designing the Claude classification around those decisions.